`AWS_REGION` decides where the Terraform file for a Claude Enterprise Frontier Safeguards (EFS) Amazon S3 bucket creates the bucket and its KMS key. Anthropic recommends us-east-1, but if the Claude Console's command names another region, use that one: "Test setup" fails for a bucket outside the region entered in the Console. The apply stops when `AWS_REGION` or the AWS profile disagrees with the `region` variable. It also stops, creating nothing, in AWS GovCloud (US), China or another separate AWS partition, or when any account already uses the bucket name.